**Q: After reading the recommendation I said "pursue Example Finishing". Has Claude for Manufacturing now logged them as selected, and can it draft the award notice?**

Not yet. The `supplier-quote-request` skill holds that a recommendation is not a decision, and that "Pursue Example Finishing" is a next step rather than a selection. A selection is recorded only when you, the buyer, say you are going with a bid, and give your name. Until then the skill tells Claude never to write *awarded*, *selected*, *chosen* or *placed* about a bid you haven't chosen, and never to draft an award notice before you have chosen.